**Q: Anthropic told us our customers apply to them directly for Enterprise Frontier Safeguards. When do we receive the eligibility list, and can we keep everyone's data in our bucket?**

The list won't be coming, and the bucket arrangement is different on this path. When Anthropic has told a platform that its customers apply directly for Enterprise Frontier Safeguards (EFS), the platform doesn't receive Anthropic's eligibility list, and marking customers as eligible isn't part of its job. Every customer has to hold a bucket and a key of their own. Reviewing Safety Cases falls to each customer individually too. For these accounts, use the onboarding steps for a customer who applies to Anthropic.